# Memo: conventions for agent identity credentials

**To:** engineers building on Claude Managed Agents
**Re:** `wag` credentials (workload authorization grants, beta, available by request)

A `wag` credential lets an agent call an MCP server under its own identity instead of a user's. Please follow these conventions when adding one to a vault.

**One account, one vault.** If we hold two accounts behind a single MCP server URL, such as `acme-prod` and `acme-sandbox` on an issue tracker, each gets its own credential in its own vault, with `aud_tenant` set to the account's identifier. A session uses just one credential per server URL. Reference the vault for the account you mean and leave the other out.

**No special precedence.** Don't assume that the `wag` type wins or loses when two credentials match one server. It obeys the rules that govern all MCP credentials, whether the duplicate is in the same vault or the matches come from several vaults.

**Stay inside the limits.** An `aud_tenant` value has a ceiling of 256 characters and must be printable ASCII with no spaces, so `acme-prod` passes and `acme prod` doesn't. The `scope` string is limited to 512 characters and 16 OAuth scope values, and scopes reserved by Anthropic can't be among them. An `auth` object within the limits looks like this:

```json
{
  "type": "wag",
  "mcp_server_url": "https://mcp.example.com/mcp",
  "scope": "tickets:read",
  "aud_tenant": "acme-sandbox"
}
```

**Identity providers.** Letting an identity provider decide which agents get access is a beta capability. A team that wants it should name its provider in the access request to get the integration details.